**Why aren't `Model` and friends real enums?**

*I've written Java for years, and a set of named values is what `enum` is for. Why did the Anthropic Java SDK go with look-alike classes?*

Forward compatibility drove the choice. A plain Java `enum` is closed and isn't trivially forward compatible. If the Claude API were updated to respond with a value that the installed SDK had never seen, a real `enum` could lead to runtime exceptions in your application.

The Anthropic Java SDK therefore uses open, enum-like classes, such as `Model` and `AnthropicBeta`. Openness has a second benefit on the sending side: each class offers an `of(String)` factory method, so you can construct one from any string, including a value that your SDK version doesn't define yet.